An operations lead documenting a new binder design workflow has three blanks to fill: where session data is processed, how long it is kept, and whether it feeds future models.

The Binder Gauntlet guide, in Anthropic's anthropics/life-sciences repository, answers for the program in which the work runs, on a Standard Use grant. Processing takes place on Anthropic's first-party service, under the program's published terms. Anthropic retains program usage for 30 days on every program surface. Zero data retention is not available, and existing zero-retention or custom-retention agreements do not apply to usage under a grant. The guide also states that Anthropic never uses program usage for model training or product improvement.

The lead should therefore record 30 days as the retention period for this workflow, whichever program surface the team selects.